When an adapter of Claude for Financial Advisors learns something true of just one connected system, that note does not go into a `SKILL.md` or an `agents/<name>.md` file. Skills and agents in the plugin speak about connectors only in generic terms, and describing an individual provider is something they never do. The place for such provider-specific description is the `providers/` folder.